Lab notebooks go into a materials-science startup's parser, and tidy JSON records come out, with structured outputs holding Claude's reply to a schema. The pipeline has no branch for a declined request, because the developer assumes that a second model will always step in.

That assumption fails when schemas are involved. Server-side fallback, the beta Messages API feature that reruns a refused request on another model (`fallbacks` field, `server-side-fallback-2026-07-01` beta), has a limit here: a request that uses structured outputs or strict tool use can come back as a refusal with no further fallback attempt.

Before parsing, the pipeline should check `stop_reason`. When it is `refusal`, there is no answer to load as a record, so the notebook entry can be set aside for a person to handle. The same check belongs in any agent that combines strict tool use with `fallbacks`.